A teacher who has grown comfortable using AI may want to help the rest of the staff get there too. Doing so means standing in front of colleagues and leading a session, which is a different job from learning alone. Claude Academy addresses this need with the course AI Fluency for pK-12 Train the Trainer. It equips an educator to take what they gained in AI Fluency for pK-12 Educators and use it to run a session of their own.